**The stock workers for self-hosted Claude Managed Agents don't give me enough control. Can I write my own, and is there anything to crib from?**

You can. Skip both the `ant` CLI worker and the SDK workers, call the Environments Work endpoints directly, and build the worker yourself. It then takes on the jobs that the SDK workers perform in this beta feature.

The existing worker code is the reference to read, and it lives in three repositories:

- Python: `src/anthropic/lib/environments` in `anthropics/anthropic-sdk-python`
- TypeScript: `src/lib/environments` in `anthropics/anthropic-sdk-typescript`
- Go: `lib/environments` in `anthropics/anthropic-sdk-go`

Each of those GitHub directories contains the worker's source for that SDK.